Yesterday a tenant administrator uploaded one ZIP containing eight add-on packages for grant reviewers. Today the reviewers report that nothing new was installed in Claude Desktop, and he suspects that the upload failed.

The starting setting explains it. In Claude for Government, a ZIP that holds several plugins is a marketplace archive, and plugins added from a marketplace archive start with the **Members choose** install behavior. **Members choose** offers a plugin to members, who install it themselves from their organization's plugins in Claude Desktop.

He has two options. The reviewers can install the plugins they want from their organization's plugins. Or he can open the **Plugins** card under **Settings > Config** in the admin portal, set **Auto-install** on a plugin's row, and save the change. **Auto-install** puts that plugin on every member's Claude Desktop with no member action, not only on the reviewers' machines.